**I need to write type definitions for Managed Agents message previews. What are the JSON shapes?**

There are two. On a Claude Managed Agents stream opened with `event_deltas[]=agent.message`, the announcement nests the upcoming event's `type` and `id` under `event`:

```json
{"type": "event_start", "event": {"type": "agent.message", "id": "sevt_01abc..."}}
```

Each text fragment that follows refers back through a top-level `event_id`:

```json
{"type": "event_delta", "event_id": "sevt_01abc...", "delta": {"type": "content_delta", "index": 0, "content": {"type": "text", "text": "Here is the summary"}}}
```

So the delta type needs `event_id` plus a `delta` object with `type`, `index` and `content`, where `content` holds `type` and `text`. Don't declare a top-level `id` or `processed_at` on either shape, since these events carry neither. The complete text comes later in the buffered `agent.message`.